Key rotation on GitHub's side calls for no manual refresh when GitHub Actions is registered correctly as a federation issuer for the Claude API, because Anthropic updates the keys automatically. This works from public information: anyone can read GitHub's OIDC discovery document and its JWKS (JSON Web Key Set). To get this behavior in Workload Identity Federation, register the issuer in discovery mode with these two fields:

```json
{
  "issuer_url": "https://token.actions.githubusercontent.com",
  "jwks": { "type": "discovery" }
}
```